# `--wait-for-auth <sec>`

`--wait-for-auth <sec>` makes the MCP Inspector CLI poll the OAuth state file until a token for `--server-url` appears, and then inject that token. It is meant for use after handing a login off to a human. If `<sec>` seconds pass with no token, the command times out with exit code `3` (`auth_wait_timeout`). This example waits up to 120 seconds:

```bash
mcp-inspector --cli --transport http --server-url https://api.example/mcp \
  --wait-for-auth 120 --method tools/list
```